Suppose your pull request merged and GitHub deleted its branch, or your branch was never pushed, and you then run `claude --cloud` to start a Claude Code cloud session. The session begins from a different starting point, and you decide whether that is good enough. Continue with it when it contains what the task requires. Otherwise the way to get your branch cloned is to push it and launch a fresh session. The terminal flags this case with a line starting `Branch <name> is not on GitHub`.